The `sign_out` action on a member, called as `POST /v1/organizations/users/{user_id}/sign_out`, is in beta in the Claude Admin API. For a Claude Enterprise (claude.ai) organization it signs that person out everywhere and leaves their membership intact. It differs from `DELETE /v1/organizations/users/{user_id}`, which removes the member from the organization. Members holding the `owner`, `membership_admin` or `primary_owner` role cannot be modified or removed through this API.